**Stale prompts are a quality nit, not something that breaks production. Right?**

*I'd skip an audit before moving our support bot to Claude Opus 5.*

One leftover can be an outage. In Anthropic's support-desk example, `/claude-api prompt-audit` (a Claude Code command from the Claude API skill) ranked this finding first: `budget_tokens` returns a 400 error on Claude Opus 5, so the request code could not run against its own target model. It also caught contradictions: one line required confirmation before every refund while another said to process eligible refunds immediately, and one line wanted a complete recap and a three-sentence maximum. Finally, a `<scratchpad>` reasoning scaffold and a mandatory 6-step procedure fought the model; the procedure, plus an order to investigate fully, forced four tool calls on a "where's my package" ticket.